**Choosing which stage to transform first**

One organization might work on its Build stage first while another begins with Deploy, each according to its own needs. Claude Academy's AI-native SDLC playbook allows this choice of timing across the stages of the software development lifecycle (SDLC), with any dependencies listed in a play's "Prerequisites." The flexibility comes from the modular design of the plays, the core units of the playbook.